**Q: How much real testing has Blast Radius had?**

The mod's README separates live tests from the rest. In live Claude Code tests, run before the fixes that came from an independent review, `rm -rf build` was held for more than 30 seconds; Cancel kept the files and Proceed deleted them. `git reset --hard` listed the two changed files and Cancel kept them, and `git clean -fdx` was held.

Force pushes and migrations were not run. They were checked only against the command classifier, the code that recognises risky commands.

The review fixes are covered by tests of the classifier, the measuring step and the hold queue, run with Node against a stand-in for Claude Code. The README states that the fixes hadn't been re-run in a live session.